**When a pasted key set goes out of date**

An administrator pasted a deployment's keys into the authorization server, and now a new set exists. The old copy must be swapped immediately for the entire new set, and the same swap is made in any registered client. These keys belong to a self-hosted Claude Managed Agents deployment and are used to verify the JWTs it signs, called workload authorization grants. The alternative to pasting is fetching the set from the deployment's `jwks_uri`, in which case a copy is held for 5 minutes at most.